Selecting **Edit details** in the Claude Console lets you update two properties of a Claude Platform workspace: its name and its color. To reach it, select the workspace from the list and open its **More actions** menu, shown as three dots. Make the change and save it. The default workspace, which every organization has, can't be renamed, and it can't be archived or deleted either.